On a podcast network's own servers, an agent clears out old audio masters. A producer interrupts it while a deletion is pending, and the developer treats the files as safe.

That assumption fails in Claude Managed Agents (beta) with async tools. The interrupt ends the agent's scripts, and the server closes their open tool calls with error results. In a self-hosted sandbox, however, a worker can still run a call that the server closed, for instance the next time it claims the session. A closed call shouldn't be relied on to prevent an action there, so the masters need protection that doesn't depend on the close.

Replying late changes nothing either. An answer sent for a closed call has no effect on that call. The thread may still flip to `running` and back to idle, which isn't a sign that the answer was applied.